**Q: How does my Windows Zoom Meeting SDK app find out whether it's been allowed to record? I'm working from the Zoom plugin's templates.**

Look at `MeetingRecordingCtrlEventListener`, the recording listener template in the partner-built Zoom plugin's Windows Meeting SDK reference in Anthropic's knowledge-work-plugins repository. It implements four methods about recording privileges. `onRecordPrivilegeChanged(bool bCanRec)` reports that the privilege was granted or revoked. `onRecordingPrivilegeRequestStatus(RequestRecPrivilegeStatus status)` and `onLocalRecordingPrivilegeRequestStatus(RequestLocalRecordingStatus status)` each log the status of a privilege request, the second for local recording. `onLocalRecordingPrivilegeResponse(bool bAccept)` reports whether the local recording privilege was accepted or denied.

```cpp
void MeetingRecordingCtrlEventListener::onRecordPrivilegeChanged(bool bCanRec) {
    std::cout << "Recording privilege: " << (bCanRec ? "granted" : "revoked") << std::endl;
}
```